**How the Claude Office add-in keeps a Foundry session alive without a key**

Silent renewal ahead of expiry, plus a single re-authentication when Azure rejects a token early, is how Claude for Microsoft 365 maintains a user's Microsoft Entra ID token for a Microsoft Foundry resource. Requests carry that token as `Authorization: Bearer` to `<resource>.services.ai.azure.com`. Where silent sign-in isn't possible, a Microsoft prompt appears, and a first-time sign-in is followed by an automatic connection. This behavior belongs to keyless Foundry sign-in, and the mechanism that acquires the token inside Office is Nested App Authentication.